`exam-forecast`, a skill in the law-student plugin of Anthropic's claude-for-legal repository, produces its forecast by combining the patterns found across a professor's past exams with the student's current syllabus. Below the title, its template begins with three fields:

```markdown
**Past exams analyzed:** [N]
**Sample confidence:** [thin (<3) / moderate (3-5) / strong (6+)]
**Caveats:** [e.g., "one of the past exams was an open-book final; your upcoming is closed-book. Pattern transfer is partial."]
```

The caveat example shows the kind of mismatch the skill wants recorded: when exam formats differ, past patterns carry over only in part.